Lucía produces online lectures and has asked a developer for a Windows tool that saves meeting video, grabs shared slides and plays a prepared clip into the call. The developer wants working code to start from.

The `zoom-meeting-sdk-windows` skill in the partner-built Zoom plugin (GitHub repository anthropics/knowledge-work-plugins) keeps media examples for the Zoom Windows Meeting SDK in `examples/`:

- `raw-video-capture.md`: raw video capture in the YUV420 format, recording versus streaming, and permissions.
- `share-raw-data-capture.md`: screen share capture as YUV420 frames.
- `send-raw-data.md`: sending custom video, audio or share through a virtual camera, mic or share.
- `local-recording.md`: local MP4 recording, with permission flow and encoder monitoring.
- `custom-ui-video-rendering.md`: Custom UI video with an active speaker plus gallery layout.

Raw YUV files have no headers, so playback needs the format stated explicitly:

```cmd
ffplay -video_size 1280x720 -pixel_format yuv420p -f rawvideo output.yuv
```